A legal team that receives many non-disclosure agreements may want lawyers to see only the ones that break from the team's standard positions. Claude Cowork can do that sorting: it checks every incoming NDA against the team's playbook of accepted positions, sends standard paper on for signature, and passes counsel only the off-standard points. Claude Academy walks through this workflow, from setup to a scheduled daily run, under the title "NDA triage at scale."